Code execution and file creation, which lets Claude run code to build files such as Excel spreadsheets and PDFs during a conversation, is enabled by default on Claude's Free, Pro, Max and Ultra plans. On these four plans network access is also enabled, and that access allows Claude to install software packages from approved sources.